A `resources` entry with `checkout: { type: 'branch', name: 'main' }` mounts a repository's `main` branch in a Claude Managed Agents (beta) session. Written in TypeScript for `client.beta.sessions.create`:

```ts
resources: [
  {
    type: 'github_repository',
    url: 'https://github.com/owner/repo',
    authorization_token: process.env.GITHUB_TOKEN,
    checkout: { type: 'branch', name: 'main' },
  },
],
```

The value read from `GITHUB_TOKEN` is the repo clone token. It is a separate thing from the credential that authenticates the GitHub MCP server, which lives in a vault.